Mei runs a browser-based design helper for small shops. When Claude offers several product-card styles, she wants shoppers-turned-editors to see a small styled sample of each, and she needs to know what kind of markup will reach her page.

The TypeScript Claude Agent SDK covers this with `toolConfig.askUserQuestion.previewFormat` set to `"html"`. Options in an `AskUserQuestion` call, the tool Claude uses for clarifying questions, then carry a `preview` field holding a styled `<div>` fragment:

```json
{
  "label": "Compact",
  "description": "Title and metric value only",
  "preview": "<div style=\"padding:12px;border:1px solid #ddd;border-radius:8px\"><div style=\"font-size:12px;color:#666\">Active users</div><div style=\"font-size:28px;font-weight:600\">1,284</div></div>"
}
```

The SDK rejects `<script>`, `<style>`, and `<!DOCTYPE>` before Mei's `canUseTool` callback, the function that receives the question, ever runs. In this sample the styling sits in inline `style` attributes. Some options arrive without a preview, so her rendering code tests the field for `undefined` first.